To find Slack's own ID for a workspace connected to Claude Tag, Claude's Slack teammate feature, read `slack.workspace_id` on a `slack_workspace` object. A value looks like `T01ABCD2EFG`, and it differs from the object's API `id`, which looks like `slws_011CZkZnWa7xPc3uJfZe5LgT`. This Python loop prints Slack's IDs without pagination code, since further pages load as needed. It expects the key in `ANTHROPIC_API_KEY`.

```python
client = anthropic.Anthropic()

for workspace in client.beta.organization.claude_tag.slack_workspaces.list():
    print(workspace.slack.workspace_id)
```

The call is the workspace list method of the Claude Tag API, available in beta to Claude Enterprise organizations only.